`sandbox.credentials.envVars` can mix modes in one Claude Code settings file. The example below denies `NPM_TOKEN`, removing it from the environment of sandboxed commands, and masks `GITHUB_TOKEN`, with the real value substituted on requests to `api.github.com`. It belongs in user or managed settings, because `mask` entries are dropped from project and local files.

```json
{
  "sandbox": {
    "credentials": {
      "envVars": [
        { "name": "NPM_TOKEN", "mode": "deny" },
        { "name": "GITHUB_TOKEN", "mode": "mask", "injectHosts": ["api.github.com"] }
      ]
    },
    "network": {
      "tlsTerminate": {},
      "allowedDomains": ["api.github.com"]
    }
  }
}
```